A freelancer inherits a fitness-tracking dashboard in which Claude computes weekly training statistics in a sandbox. The client's note says only that the integration is old and should be brought up to date. The freelancer needs to know which line to change.

The dashboard uses the Claude API's code execution tool, which runs code in a sandboxed container, and its requests name the legacy Python-only version. Upgrading means editing the tool type in each request:

```diff
- "type": "code_execution_20250522"
+ "type": "code_execution_20250825"
```

A later version works as the target too: `code_execution_20260120` or the latest, `code_execution_20260521`. With a current version, Claude can run Bash commands and perform file operations, and no beta header is required. Because the dashboard reads results programmatically, the freelancer should also review its response handling, since the API sends new block types after this upgrade.